**Seeing Claude Code token use and cost per model**

A single day of Claude Code activity can involve more than one model, such as `claude-opus-5-5` and `claude-sonnet-5-5`. The Claude API's beta usage report at `GET /v1/organizations/usage_report/claude_code` accounts for each one separately. Per model it reports input tokens consumed (`input`), output tokens generated (`output`), cache creation tokens (`cache_creation`) and cache read tokens (`cache_read`) under `tokens`, next to the `model` name and an `estimated_cost`. These per-model entries make up the `model_breakdown` array of a usage record.